# Decision guide: is List Effective Spend Limits the right call, and what does `source` say?

**First question: which kind of organization is it?** For a Claude Enterprise organization that needs each member's effective spend limit next to their period-to-date spend, the Claude API call is `GET /v1/organizations/spend_limits/effective`. For a Claude Console organization, this endpoint is not supported.

**Second question: where did a member's limit come from?** Each returned row has a `source` object, the scope the limit was inherited from. The row's `scope` object draws on the same seven types. Branch on `type`:

- `user`: a single member, named by `user_id`.
- `seat_tier`: read the `seat_tier` field.
- `rbac_group`: read `rbac_group_id`.
- `organization_service`: read `service`.
- `organization`: no further identifying field.
- `workspace`: `workspace_id` picks out one workspace of a Claude Console organization.
- `usage_tier`: the monthly spend cap that Anthropic sets for a Claude Console organization according to its usage tier, or a larger cap that Anthropic has granted.

**Third question: might the limit be temporarily raised?** Only a `source` of type `user`, the member's own per-user limit, can come with a non-null `auto_raise`, and only if that limit has an automatic raise. The object then supplies `expires_at`, `reverts_to` and `spend_limit_increase_request_id`. The last is the `slir_...` ID of the increase request that was automatically approved to set the limit. Every other case yields `null`.

**A caution for code that models the `usage_tier` type.** This cap is read-only. Its `updated_at` cannot serve as a change signal, since both `created_at` and `updated_at` are fixed at the organization's creation time while `amount` can change.